A new hire clones the team repository, starts her first interactive terminal session of Claude Code there, and sees a prompt listing files located outside the project folder. She is unsure whether to accept.

The prompt is the approval dialog for external imports. CLAUDE.md files can load other files with `@path` lines, and an import in a project-level memory file counts as external when its path resolves outside the working directory, for example `@~/.claude/my-project-instructions.md`. Claude Code shows the dialog the first time an interactive terminal session starts in a project with such imports, to protect her from files that other people commit to a shared project. She should read the listed paths before answering. If she declines, those imports stay disabled and the dialog doesn't appear again.